The Google Cloud project you pick for customer-owned storage hosts the Google Cloud Storage bucket that keeps a workspace's Sealed Safety Data under Enterprise Frontier Safeguards (EFS, beta). It has to be a project where no automation removes custom roles, grants, or buckets. Alongside the project, have two tools ready for the setup: the Google Cloud CLI, and Terraform at version 1.9 or later.